Marisela runs the support tooling for a mid-sized furniture retailer. She rewrote the instructions that her team sends to Claude for drafting customer replies, and her manager asked a question she could not answer: is the new version better than the old one, or does it only feel better?

What she needs is a prompt evaluation, or eval, which measures the quality of a prompt. Anthropic teaches this in its prompt evaluations course, found in the `prompt_evaluations` folder of the anthropics/courses repository on GitHub. The course has nine lessons. Anthropic describes it as covering "everything you need to know to implement evaluations successfully in your workflows with the Anthropic API", and the repository lists its aim as learning how to write production prompt evaluations. Marisela can open `prompt_evaluations/README.md` in that repository, where the table of contents lists all nine lessons.